Zoom Whiteboard for Claude is a plugin listed in the Claude marketplace on claude.com. With it, a user creates and manages AI-powered whiteboards in Zoom without leaving Claude. The listing sums up the plugin in one line, "Create and manage AI-powered whiteboards in Zoom directly from Claude," and offers an "Add to Claude" link. The whiteboards are in Zoom, while the requests to make or manage them come from Claude.